Naming the deliverable is one of the three things a good Claude Cowork prompt does, alongside naming the inputs and any nuances. It means telling Claude what to produce, including its format and length. Examples are "a one-page brief," "a slide for the QBR," and "a ranked list with notes per candidate." Specifics of this kind save the user from having to regenerate the output.